# Code Review: Streaming a Thread on Claude Platform on AWS

A teammate submitted this curl script for Stream Session Thread Events, the Managed Agents beta endpoint that streams one session thread. The target is Claude Platform on AWS.

```bash
curl https://aws-external-anthropic.$AWS_REGION.api.aws/v1/sessions/$SESSION_ID/stream \
    -H 'anthropic-version: 2026-10-21' \
    -H 'anthropic-beta: managed-agents-2026-04-01' \
    -H "Authorization: Bearer $ANTHROPIC_API_KEY"
```

**Comment 1, path.** The thread segment is missing. This endpoint takes two string path parameters, `session_id` and `thread_id`, and its path is `/v1/sessions/{session_id}/threads/{thread_id}/stream`.

**Comment 2, authentication.** The bearer API key comes from the `api.anthropic.com` form of the call. The Claude Platform on AWS form signs the request with AWS SigV4, using `--aws-sigv4` and `--user`, and sends the session token in `x-amz-security-token`.

**Comment 3, headers.** The endpoint accepts three optional headers: `anthropic-version` (string), `anthropic-beta` (array of `AnthropicBeta`) and `anthropic-workspace-id` (string). The script sends the first two. The AWS form also sends `anthropic-workspace-id`, so add it.

Revised version:

```bash
curl https://aws-external-anthropic.$AWS_REGION.api.aws/v1/sessions/$SESSION_ID/threads/$THREAD_ID/stream \
    -H 'anthropic-version: 2026-10-21' \
    -H 'anthropic-beta: managed-agents-2026-04-01' \
    --aws-sigv4 "aws:amz:$AWS_REGION:aws-external-anthropic" \
    --user "$AWS_ACCESS_KEY_ID:$AWS_SECRET_ACCESS_KEY" \
    -H "x-amz-security-token: $AWS_SESSION_TOKEN" \
    -H "anthropic-workspace-id: $ANTHROPIC_AWS_WORKSPACE_ID"
```

Notice that `$AWS_REGION` appears twice, once in the host name and once in the signing string, where the last component is `aws-external-anthropic`.